**Q: Which slug hides "Always allow FactSet tools" on the connector approval card in Claude for Excel?**

None does. In the Claude for M365 add-ins, no `disabled_features` slug and no other configuration key removes the "Always allow" button from a connector's approval card. The `permission_mode.dangerously_always_allow` slug removes a different button, "Dangerously always allow", and `permission_mode.accept_all_edits` leaves connector "Always allow" choices unaffected.

What you can control is whether users get the connector at all. To keep it from them, leave its server out of the `mcp_servers` configuration key. If you manage the add-in from the Enterprise Admin Console, withhold the server there instead.